**How to steer animation in HTML and React output from Claude**

Claude Opus 4.5 and Claude Opus 4.6 build complex, real-world web applications and have strong frontend design. Given no guidance, however, models can fall back on generic patterns, a look that users call the "AI slop" aesthetic. These steps apply Anthropic's sample prompt to animation.

1. Add Anthropic's `<frontend_aesthetics>` snippet to the system prompt. The snippet tells Claude that its outputs drift toward the generic and "on distribution", and it points Claude at typography, color and theme, motion, and backgrounds.

2. Read the motion bullet, which is the part that governs animation:

```text
- Motion: Use animations for effects and micro-interactions. Prioritize CSS-only
solutions for HTML. Use Motion library for React when available. Focus on high-impact
moments: one well-orchestrated page load with staggered reveals (animation-delay)
creates more delight than scattered micro-interactions.
```

3. Match the request to the target. For a plain HTML page, the bullet puts CSS-only solutions first. For a React project, it calls for the Motion library, on the condition that the library is available.

4. Review where the animation effort went. A staggered reveal brings elements in one after another, each with its own `animation-delay`. The bullet ranks a single well-orchestrated page load of this kind above many micro-interactions, meaning small animated responses, spread around the page. It still lists micro-interactions as a use for animation.

5. Consult the full frontend-design skill definition for further reference. Anthropic publishes it on GitHub in the `anthropics/claude-code` repository, at `plugins/frontend-design/skills/frontend-design/SKILL.md`.